**A dragged-in screenshot that Claude never sees**

Rafael, a front-end developer, drags a mockup from his desktop into the Claude Code terminal prompt and `@`-mentions a style guide from another project. Neither reaches the conversation. No `Read` deny rule names those files, but his team's settings turn on `permissions.blockReadsOutsideWorkingDirectories`.

That setting explains it. When it is on, or when the session runs with the `--restricted` flag, Claude Code leaves an attachment out of the conversation if it comes from a path where the setting or flag refuses Claude's file reads. Four kinds of attachment are affected: `@`-mentioned files and directories, images whose path is pasted or dragged into the terminal prompt, files re-read after changing on disk, and the selection and open-file context a connected IDE shares with a terminal session.

Rafael needs to attach the mockup and guide from a location where Claude's reads aren't refused, such as his project's working directory.